Suppose a command run by an agent prints a database password into its tool result. If that session on your self-hosted Claude Managed Agents server is later reviewed for risky behavior, the password travels to your inference provider along with the rest of the session history. The review itself is performed by Claude Haiku 5.5, called through that provider at your organization's expense. Both consequences come with using risk detection.